**Q: Where do I get Claude for Excel, and which plan do I need?**

Install Claude for Excel from the Claude for Microsoft 365 listing on Microsoft AppSource. Note that the listing is named Claude for Microsoft 365, so look for that name.

As for the plan, Claude for Excel is available on all paid plans. Once it is installed, Claude appears as a sidebar that can read your whole workbook, including its tabs, formulas and the relationships between cells. A good first step is to open a spreadsheet you inherited and ask "Walk me through this workbook."